The `search-discovery` skill in Anthropic's `anthropics/commerce-agents` repository states its goal in one line: "Turn the need the customer described into a few options and a recommendation, in as few turns as the request allows." The skill belongs to the shopping agent, which a business embeds in its app for customers. The goal sets both the output, a few options plus a recommendation, and the pace, which is the smallest number of turns that the particular request permits.